**Hook output dropped during MCP elicitation in Claude Code**

When a Claude Code hook handling an elicitation prints correct JSON and its event-specific output has no effect, check how the script exited. Only exit code 0 gets that output applied, and every non-zero status, 2 included, causes Claude Code to discard it. The field in question is `hookSpecificOutput`, and this exit-0-only rule belongs to the `Elicitation` and `ElicitationResult` events.